Lena's sandboxed sessions suddenly refuse to open her project folder on Windows. She traces it to an earlier setup script that permanently blocked the project's `.env` file.

Anthropic Sandbox Runtime (srt), in alpha on Windows, means persistent exclusions as lasting choices for stores. These are paths recorded with the profile read grant. A recorded exclusion is protected in every session, and no session can then use a directory above it as a write root. With `.env` recorded, the project directory sits above an exclusion and is refused. A session's own `denyRead` or `credentials.files` paths should not be recorded this way.

Lena fixes it by running the grant once more with the list she does want and `replaceExclusions: true`, which on the command line is:

```
srt-win profile grant --exclude <path> --replace-excludes
```

The `.env` file then belongs in the session's own `denyRead` or `credentials.files` entries.